Picture three Claude Console organizations under one parent organization, where only one has the beta Enterprise Frontier Safeguards on Claude Models on Google Cloud (Anthropic managed). Activity recording in that organization can't be turned off by its own team, but it doesn't spread up to the parent or across to the other two. Eligible organizations linked to your Verification Portal profile are a separate path. The recording comes from the Compliance API.